Databases with no size bound, expiration handling, and reliance on self-asserted client metadata are the costs a server takes on when clients register themselves on the fly at the authorization server's register endpoint. That style of registration is Dynamic Client Registration, abbreviated DCR. These three drawbacks were part of the motivation for SEP-991, the Model Context Protocol (MCP) proposal created 2025-07-07 that put forward Client ID Metadata Documents.